**Most predictable way to get an 8D bounced?**

Propose the same action that already failed once. The 8D reference of the root-cause-capa skill in Claude for Manufacturing calls that "the single most predictable way for this document to be rejected."

The warning applies to D7, the discipline of the eight-discipline (8D) report that covers preventing recurrence. It comes up when the skill's recurrence check finds a prior CAPA (corrective and preventive action) that failed. In that case, repeating the old action offers the customer a fix that has already been shown not to work. The skill instead has Claude write D7 so that it addresses why the earlier fix did not hold.